**Telling a Zoom webinar practice session from the live event**

Before a Zoom webinar begins, its hosts have the option of a practice session, during which attendees are not yet able to join. An app embedding the webinar can distinguish that state from the live broadcast by reading a status string: `'practice'` for the practice session and `'webinar'` once it is live. The Zoom plugin's Meeting SDK webinars reference, in anthropics/knowledge-work-plugins, shows this string arriving as `payload.status` on the `meeting-status-changed` event.

```javascript
// Detect practice session
client.on('meeting-status-changed', (payload) => {
  if (payload.status === 'practice') {
    console.log('In practice session - attendees cannot join yet');
  } else if (payload.status === 'webinar') {
    console.log('Webinar is live');
  }
});
```